When a number in a finished deliverable looks wrong, a user has several ways to trace it. One is to ask directly, "Where did this figure come from?" and be shown its origin. Another is to scroll up through the steps, files and tools recorded during the run, expanding Claude's thinking to read why it made a decision. These checks follow the basic review Anthropic recommends, which is reading the produced files as if a colleague had written them. All of this applies to Claude Fable 5 in Claude Cowork, where the run's record stays in the conversation.